**Q: Am I right that the Claude Code Migration Kit doesn't want Claude patching the same translation bug file after file?**

You are. The CLAUDE.md of Anthropic's Claude Code Migration Kit has a standing rule called "recurring failures move upstream." Fixing one instance is fine. Once Claude sees the same failure twice more, it should stop fixing instances and do three things: write up which rule produced the failure, queue the rulebook amendment, and propose regenerating the slice that the rule touched. The amendment is queued rather than applied because the rulebook is read-only inside loops; amendments go to the human and are applied between batches.